**Tabs MCP connector: which tools cover contracts?**

Five tools carry the `contracts_` prefix in the Tabs MCP connector, the Model Context Protocol connector that lets assistants like Claude query billing, revenue and contract data in Tabs:

- `contracts_get`
- `contracts_list`
- `contracts_billing_term_groups_get`
- `contracts_performance_obligations_get`
- `contracts_usage_get`

Three related tools sit alongside them under different prefixes. Commitments have a pair, `commitments_get` and `commitments_list`, while renewals have a single tool, `renewals_list`. That makes eight tools for contracts, commitments and renewals, and the renewals group is the only one of the three without a matching `_get` tool.